`gcp-inference-worker` is an example federation rule for Workload Identity Federation on Claude Platform. It binds a Google service account to an Anthropic service account. The `match` block checks the token's audience and its `sub` and `email` claims, `target` names the Anthropic service account, and the remaining fields set the issuer, workspace, OAuth scope and token lifetime. IDs ending in `...` are placeholders.

```json
{
  "name": "gcp-inference-worker",
  "issuer_id": "fdis_...",
  "match": {
    "audience": "https://api.anthropic.com",
    "claims": {
      "sub": "104892101234567890123",
      "email": "inference-worker@my-project.iam.gserviceaccount.com"
    }
  },
  "target": {
    "type": "service_account",
    "service_account_id": "svac_..."
  },
  "workspace_id": "wrkspc_...",
  "oauth_scope": "workspace:developer",
  "token_lifetime_seconds": 600
}
```